Named falsifiers are commitments placed in a round's proposal during a Claude cost search, worded as "if X happens, the lever is dead; say so". A lever here is the one axis being changed. Their value showed in one measured search. Both round-2 cells came in just below the predicted intervals, the optimizer acknowledged this and re-centered, and the falsifier it registered for round 3 cleanly caught that the prompt lever produced no win.